Ravi prepares a list of top Claude spenders for department heads, and former employees keep turning up on it. He has been deleting their rows by hand.

The legacy `GET /v1/organizations/analytics/user_cost_report` endpoint, available on Claude Enterprise with a `read:analytics` API key, can drop them. Setting `exclude_deleted_users=true` omits rows for users marked `deleted: true`, which covers deleted accounts and people who are no longer members of the organization or its associated organizations. The parameter defaults to false, which explains why those rows appeared.

```
GET /v1/organizations/analytics/user_cost_report?starting_at=2026-03-01T00:00:00Z&exclude_deleted_users=true&limit=100
```

One side effect matters for Ravi's script: a page may now contain fewer rows than `limit`. A short page does not prove that the data has ended, so the loop should check `has_more` and pass `next_page` as `page`.